**Don't assume "received" always means a subagent's report**

A handler built for the primary stream of a Claude Managed Agents (beta) session may treat every incoming message as a subagent's report or question. Pointed at a subagent's own stream, that logic mislabels the delegated task, because for the child the task is an arrival. Direction is always expressed from the viewpoint of the thread whose stream you are reading: arrivals on that thread are `agent.thread_message_received`, and messages leaving it are `agent.thread_message_sent`.